Commure uses a Claude skill to clear out old feature flags, according to CEO and founder Tanay Tandon in "The Claude Code guide for startups" (August 20, 2026). One of its engineers invokes the skill with an instruction to the tune of "for every feature flag already released to everyone, open a PR removing it and the associated code," and then reviews what comes back. Tandon said that migrations which used to eat a lot of dev cycles are now "a plan and a fan out, done in a couple of hours."